"Monthly" does not mean the same span for every product in the daily summaries from `GET /v1/organizations/analytics/summaries`, the Claude API's Get Activity Summaries endpoint for Claude Enterprise organizations (`read:analytics` scope required). A 30-day rolling window applies to Claude in Office and Claude Science, reported as `office_agent_monthly_active_user_count` and `science_monthly_active_user_count`. A 28-day rolling window applies to Slack users active in Claude Tag, reported as `claude_tag_monthly_active_user_count`. A side-by-side comparison of these fields therefore compares periods of different length.